Comparing Sonnet with Haiku on a text extraction task calls for model IDs that can return schema-conforming JSON in both families. On the Sonnet side, a developer can test `claude-sonnet-5-6`, `claude-sonnet-5-5`, `claude-sonnet-5` and `claude-sonnet-4-6`. The Haiku candidates are `claude-haiku-4-5-20251001` and `claude-haiku-5-5`. Each of them supports the stable Claude Platform feature in which the response follows a JSON schema from the request, known as structured outputs.